**Q: I figured the `/metadata` route for project documents in the Claude Compliance API returns everything, the text plus some extra fields. Is that how it works?**

No, the text is not included. "Get project document metadata" returns metadata only, without the content body. To fetch what the document says, call the sibling endpoint, which has the same path minus the `/metadata` suffix:

```
GET /v1/compliance/apps/projects/documents/{document_id}/metadata
GET /v1/compliance/apps/projects/documents/{document_id}
```

The first request yields a `DocumentMetadataResponse`, with fields such as `filename`, `size_bytes` and `md5` but no `content` field. The second yields a `DocumentRetrieveResponse`, whose `content` string holds the document's text. If you need both the size and the text, you make both calls.